Marcus built a front-desk app on Zoom that marks guests as arrived and edits their invitations. Now the receptionists want to invite new guests from it, and he expects his current permission to cover that.

The classic OAuth scopes reference in the Zoom plugin (anthropics/knowledge-work-plugins) splits the work between two scopes, or named permissions. `visitor_management:write` covers Update an invitation, Delete an Invitation and Check in a visitor. Send an invitation is listed only under `visitor_management:write:admin`, where it is the sole API. The descriptions give no hint of this, because both scopes read "Update visitor management information"; the API lists show the difference. The admin scope does not list the other three calls either, so an app that checks visitors in and also sends invitations needs both scopes by these lists.